**The single declaration of `$.telemetry` in Claude Code**

The hooks that implement `$.telemetry` in Claude Code, any mod that calls it, and any test that answers it all rely on one shared declaration, which acts as the contract for that noun of the `$` interface. In the built-in `telemetry` mod, the declaration is kept in `types/index.d.ts`, while the hooks module itself is the file `hooks/register.ts`.